Deploying a new version of a florist's backend restarts the process that serves its ordering agent. On one deploy, a wholesaler received the same order for roses twice.

The client for this Claude Managed Agents session with async tools remembered handled events only in memory. After a restart that set is empty, and the session's history also lists answered calls. Check your own record before you start a call.

For a recorded call, send its result when you have it. If the work was lost, send an error result that says the outcome is unknown, as in this Python example, where `call` is the recorded custom tool call:

```python
client.beta.sessions.events.send(session.id, events=[{
    "type": "user.custom_tool_result",
    "custom_tool_use_id": call.id,
    "content": [{"type": "text", "text": "The client restarted; the outcome of this order is unknown."}],
    "is_error": True,
}])
```

The agent reads that text, and the client doesn't place the order again.